Rafael's agent answers his logistics questions correctly but slowly, and he cannot say whether one tool is sluggish or the agent is calling it many times.

The `agent_loop` function of the Claude Cookbook "Tool evaluation" notebook (September 10, 2025; Python, `claude-sonnet-4-6`) measures both. It reads `time.time()` before and after every tool call and keeps a record per tool in the form `{tool_name: {"count": N, "durations": [...]}}`:

```python
tool_duration = time.time() - tool_start_ts

if tool_name not in tool_metrics:
    tool_metrics[tool_name] = {"count": 0, "durations": []}
tool_metrics[tool_name]["count"] += 1
tool_metrics[tool_name]["durations"].append(tool_duration)
```

When the loop finishes, the function returns two values: the text of the first text block in the final response (or `None` if there is none) and `tool_metrics`. A high `count` points Rafael to repeated calls, while large entries in `durations` point to a slow tool.